Kwame manages quality at a software company's call center. His agents have begun joining customers' browsers and drawing on the page to point things out, and each does it differently. He wants to know what to record and what to teach.

The customer support co-browsing guide in the partner-built Zoom plugin (anthropics/knowledge-work-plugins) recommends tracking all Zoom Cobrowse sessions for compliance and logging agent actions for quality assurance. It also recommends training agents on privacy controls and establishing best practices for annotations, the pen, rectangle and pointer tools agents use to guide customers. Its session log looks like this:

```javascript
function logCobrowseSession(caseId, userId, role) {
  const log = {
    caseId,
    userId,
    role: role === 1 ? 'customer' : 'agent',
    timestamp: new Date(),
    sessionType: 'cobrowse'
  };

  database.sessions.insert(log);
}
```

Each entry records the case, the participant, the role and the time.